**From exploring systems to interpreting chaos results**

Looking over the systems a user operates, building and executing chaos experiments against them, and then making sense of the outcome can all be handled by Claude when it is connected to that user's Steadybit tenant. The Claude marketplace lists the integration that makes this possible as the Steadybit connector, named after the reliability and chaos engineering platform it reaches.